**Who started Chatbase, and what gave them the idea?**

Yasser Elsaid founded Chatbase, the AI customer support platform that uses Claude. Anthropic's case study on the company traces the idea to two things. Elsaid saw that emerging AI technologies, vector databases among them, had the potential to revolutionize customer support. Elsaid also studied demos showing how AI could engage in meaningful conversations with data. After looking at those demos, the founder recognized what such technology could mean for customer service, and that recognition led to Chatbase.